One customer of a laundry pickup service wants lighter starch, and another wants a folding instruction dropped altogether. The developer is about to write separate code paths for changing and removing saved preferences. In the Claude API's memory tool, which stores files under `/memories` between conversations, `str_replace` handles both. With `new_str` present, it swaps one string for another:

```json
{
  "command": "str_replace",
  "path": "/memories/preferences.txt",
  "old_str": "Starch: heavy",
  "new_str": "Starch: light"
}
```

`new_str` is optional. A call that omits it removes `old_str` and puts nothing in its place, so the application's handler must accept a missing `new_str`. After a successful edit of either kind, the recommended result is `"The memory file has been edited."`, followed by a snippet of the edited file with line numbers.